The date on which an interview was completed determines which of Anthropic's two personal data descriptions applies to it. Interviews completed in December 2025 fall under an account of the personal data that may have been processed, and interviews completed after March 23, 2026 fall under a separate account of the personal data that is processed. Both accounts concern Anthropic Interviewer, the Claude-powered research survey tool that runs on Claude Free, Pro and Max.